**Our backend is split between Go and C#, with some PHP left over. Do all three Claude SDKs know about `code_execution_20260120`, and which models accept it?**

All three do. On June 18, 2026, support for `code_execution_20260120` arrived in seven SDKs: Python, TypeScript, Go, Java, Ruby, PHP and C#. That identifier names a version of the code execution tool, the one that added REPL state persistence and served as the minimum version for programmatic tool calling.

On the model side, it was available on:

- Claude Sonnet 4.5 and newer
- Claude Opus 4.5 and newer
- Claude Fable 5
- Claude Mythos 5

In any of those languages, adopting it meant setting the tool's `type` to `code_execution_20260120`, with no beta header.